# Budget memo: what a missed schema costs on the Claude API

**For:** the team that forecasts spend on an extraction service built on Claude structured outputs, the feature that constrains a response to a JSON schema.

**The event.** In rare cases a response doesn't match its schema. Models later than Claude 5.5 can mark such a response with `stop_reason: "schema_enforcement_failed"`. The service has to discard it: its tool calls aren't run, and it stays out of the conversation history.

**The failed response is a charge.** Billing applies even when nothing can be salvaged. The `content` array may be empty, and the JSON may be absent or end partway.

**Resends are under our control.** The SDK makes no retry at this stop reason, so a second attempt happens only when our code sends one. It is worth sending, because the request is valid and can succeed. Server tools may have run during the first attempt, and they can run again during the next.

**Endless resends buy little.** Some inputs lack a value that the schema requires, and some describe a case that the schema can't express. Another attempt might not help with either. Once a repeat failure has been checked and the prompt and schema are found to agree, the request gets logged or goes to a person. It is never dropped.

**Tests are billed too.** This test-only schema forces the stop reason, because each object must hold another object and no JSON can satisfy that:

```json
{
  "type": "object",
  "properties": {
    "next": { "$ref": "#" }
  },
  "required": ["next"],
  "additionalProperties": false
}
```

A request that uses it is charged like any other. Streamed or not, it returns `content` that is empty or holds only thinking, so the spend covers neither cut-short JSON nor strict tool calls.